**Am I right that the Claude API uses one endpoint both to put a rate-limit override on a workspace and to take it off again?**

Yes. Set Workspace Rate Limits, in the Claude API's beta organization Workspaces endpoints, covers both setting and clearing rate-limit overrides:

```
POST /v1/organizations/workspaces/{workspace_id}/rate_limits/{rate_limit_id}
```

Each call applies to one rate-limit group in one workspace, which is why the path contains a `{rate_limit_id}` as well as a `{workspace_id}`. If you want to view the workspace's rate limits rather than change them, call List Workspace Rate Limits, `GET /v1/organizations/workspaces/{workspace_id}/rate_limits`.